**Q:** I figured one "invoke" permission would unlock the whole Claude API on Claude Platform on AWS. My backend sends messages and checks prompt sizes first. What do I actually grant?

**A:** You need two actions, because each public API route requires its own mapped AWS IAM action in the `aws-external-anthropic` namespace:

```text
POST /v1/messages               aws-external-anthropic:CreateInference
POST /v1/messages/count_tokens  aws-external-anthropic:CountTokens
```

`CreateInference` covers sending messages. Checking prompt size goes through the token counting route, which requires the separate action `CountTokens`. Requests that carry the `anthropic-beta` header are authorized by the same two actions, so beta variants need nothing extra. CloudTrail classifies both as Data events, its category for high-volume, data-plane operations.